Devon, a QA tester, sees garbled text coming out of a Zoom meeting bot and cannot tell whether the captured sound is bad or the speech-to-text step is at fault. He wants a copy of what the bot actually received.

The Linux transcription bot example in the Zoom plugin (partner-built/zoom-plugin in anthropics/knowledge-work-plugins) includes an optional debugging aid that saves the raw meeting audio to `meeting_audio.pcm`. The audio delegate class holds a `std::ofstream` named `debug_file`, opens it with `std::ios::binary` in the constructor, writes every mixed-audio buffer to it, and closes it in the destructor.

```cpp
std::ofstream debug_file;

// constructor
debug_file.open("meeting_audio.pcm", std::ios::binary);

// in onMixedAudioRawDataReceived
if (debug_file.is_open()) {
    debug_file.write(buffer, buffer_len);
}

// destructor
if (debug_file.is_open()) {
    debug_file.close();
}
```

Both the write and the close first check `is_open()`. The buffer written to the file is the same one sent to the transcription client.